Ten minutes before a meeting, a sales engineer needs both the customer-facing shop and the back-office screen of a carrier demo open, and he can't remember which address each one uses. In Anthropic's anthropics/commerce-agents repository, one script starts the ACME Mobile telecom example, and a flag chooses which web app comes up.

```bash
python scripts/run_demo.py telecom               # API :8002 + storefront :3002
python scripts/run_demo.py telecom --merchant     # API :8002 + portal :3102
python scripts/run_demo.py telecom --all          # both web apps over one API
```

With no flag, the API listens on port 8002 and the storefront on port 3002. With `--merchant`, the API runs with the merchant portal on port 3102. Because he wants both screens, `--all` is his command: it runs both web apps over a single API.